# On-call runbook: redirecting Claude Opus 5.6 traffic under load

This runbook is for a service on the Claude API that stores conversations and owns more than one organization. When Claude Opus 5.6 traffic has to move, each destination has a consequence.

## Sending traffic to Claude Opus 5.5

- The two models share rate limits on the Claude API, including custom ones, so this switch doesn't open a separate pool.
- Thinking blocks, which hold the reasoning that Claude Opus 5.6 produced, are not usable by Claude Opus 5.5 or any other model. A rollback or a refusal fallback is no exception.
- When the conversation returns to Claude Opus 5.6, the model reads its own blocks again.

## Sending traffic through another organization

- Claude Opus 5.6's thinking blocks function only in the account that produced them or in a linked account. On the Claude API, accounts are organizations.
- In an unlinked organization, the API drops the blocks.
- Route each stored conversation back through the organization where it began. If conversations must move between your own organizations, ask your account team about linking them ahead of time.

## Bringing traffic back to Claude Opus 5.6

- The model has a ramp limit of its own, apart from the shared rate limits. Restore heavy traffic gradually.

## Counting on Priority Tier

- Claude Opus 5.6 doesn't support Priority Tier. An organization that holds a commitment and came from Claude Opus 4.8, 4.7, 4.6, 4.5 or 4.1 must plan capacity for this model separately, and that plan belongs in place before an incident.